Whether a user must approve the identity-provider settings in Claude Desktop on third-party (3P) depends on where the settings come from. An MDM profile, the local configuration file, and the Enterprise Admin Console all apply them without approval. A bootstrap server is different: what it delivers waits for the user's approval, except when the server's address was set by machine-scoped device management, and `trustBootstrapDelivery` can override that default. These rules hold because `inferenceIdpOidc` (since version 2.7032.0) is a consent-required key.